**Q: Any hard numbers on how much time Augment Code saves developers?**

Anthropic's guide "Building effective AI agents" reports two. One enterprise customer of Augment Code, a platform that uses Claude on Google Cloud's Vertex AI to help developers work in complex codebases, finished a project in 2 weeks. That customer's CTO had estimated the work would take 4-8 months. The guide also says developer onboarding sped up from weeks to 1-2 days. Note that the project figure describes a single customer, and the comparison is against the CTO's estimate of how long the project would take.